Freelancer Yusuf has three clients this month: a PHP booking site, a Ruby inventory app and a game mod written in Lua. None of the codebases is familiar, and he wants Claude Code to jump to real definitions rather than guess from text matches.

Code intelligence plugins give Claude that navigation, plus diagnostics after its edits, in terminal sessions. Each needs a language server binary on his machine:

- For PHP, `php-lsp` uses `intelephense`, installed with npm.
- For Ruby, `ruby-lsp` uses a binary also called `ruby-lsp`, which is a gem.
- For Lua, `lua-lsp` uses `lua-language-server`, available from Homebrew, a Linux package manager or its releases page.

Yusuf installs the binary first, then runs `claude` and enters a command such as `/plugin install php-lsp@claude-plugins-official`, swapping in the plugin name for each client's language.